**The `vector_search(user_query, collection)` function**

`vector_search` is the custom Python retrieval function in the March 2024 Claude Cookbook tutorial on building a RAG system with Claude and MongoDB. It takes a query string and a MongoDB collection, embeds the query with `get_embedding` (a helper that calls VoyageAI), and builds an aggregation pipeline with two stages, `$vectorSearch` and `$project`. After running `collection.aggregate(pipeline)`, it converts the returned cursor to a list of matching documents.

```python
def vector_search(user_query, collection):
    query_embedding = get_embedding(user_query)
    if query_embedding is None:
        return "Invalid query or embedding generation failed."
    pipeline = [
        {"$vectorSearch": {"index": "vector_index", "queryVector": query_embedding,
                           "path": "embedding", "numCandidates": 150, "limit": 5}},
        {"$project": {"_id": 0, "embedding": 0,
                      "score": {"$meta": "vectorSearchScore"}}},
    ]
    results = collection.aggregate(pipeline)
    return list(results)
```